**The desk settlement procedure in the desk_agent eval**

The desk_agent eval, part of the latency cookbook in Anthropic's claude-cookbooks repository, simulates a desk assistant for auto claims at Acme Insurance, an invented insurer. The assistant follows a long policy manual in its system prompt. Section 9 of that manual, titled "Desk Settlement Procedure (Live Calls)", covers one situation: an adjuster asks for a settlement figure on a first-party physical damage claim while the customer is on the line.

Three ground rules frame the procedure. The steps are worked in order, only facts in the claim file may be used, and Section 9 controls wherever Sections 1 to 6, which supply the tables and definitions, leave room for interpretation. Documentation, correspondence, sign-off and regulatory steps are deferred until after the call and never alter the verdict or the amount. A denial is therefore reported as DENY regardless of which role must sign it.

The opening steps move from eligibility to money. Step 9.1 checks that coverage was in force, 9.2 applies exclusions, and 9.3 finds which coverage responds; any of these three can end in DENY. Step 9.4 then produces the adjusted repair cost by re-pricing the shop's estimate.

Step 9.5 uses that cost to test for a total loss. The adjusted repair cost is multiplied by 1.10, the supplement reserve, and compared with a threshold percentage of ACV, the vehicle's value as the manual computes it. The threshold is 75%, or the figure for the state where the vehicle is garaged if that figure is higher. Reaching or passing it makes the vehicle a total loss, and the vehicle amount becomes ACV plus sales tax on the ACV plus the title fee. Below it, the vehicle amount is the adjusted repair cost. Rental and salvage handling stay out of the test.